**The browser toolset's URL cleanup is minimal**

The SDK browser toolset (beta, Python and TypeScript) doesn't parse the URLs a driver reports: tab URLs, download URLs and the URL that `navigate` returns. It applies three changes only. Line breaks and other control characters become spaces, the ends are trimmed, and each URL is cut at 4,096 characters. As a result, Claude can read a username or password in a URL, the path of a `file:` URL and the contents of a `data:` URL.